Claude Desktop on third-party inference reaches Google's BigQuery MCP server at `https://bigquery.googleapis.com/mcp` over **Streamable HTTP**, and users authorize access through `["https://accounts.google.com"]`, the value of the **Authorization server** field. Sign-in relies on the organization's own Google OAuth client of the Desktop app type, whose Client ID and Client secret are entered in the server entry named `BigQuery` in the Enterprise Admin Console. The **OAuth** option that accepts those credentials is **Bring your own client**.